**Where the permission policy and MCP address appear in an agent object**

A permission policy of type `always_ask` appears in the example agent returned when a Managed Agents agent is archived with the Claude API's beta Archive Agent endpoint. It is the `permission_policy` inside `default_config`, next to `enabled: true`. That `default_config` and a `configs` array belong to the `agent_toolset_20260401` entry of `tools`. The address of an MCP server is found elsewhere: an entry with a `name`, a `type` of `url` and a `url` value, listed in `mcp_servers`.